**I wrote a hook function. How do I attach it?**

*Newbie here. I have `check_bash_command` written and want it to run for Bash calls in the Claude Agent SDK for Python. What connects it?*

Register it through the `hooks` option of `ClaudeAgentOptions`. That option is a dict whose keys are event names, such as `"PreToolUse"`, and whose values are lists of `HookMatcher` objects. Each `HookMatcher` takes a `matcher` and a list of hook functions, and you import it from `claude_agent_sdk`. Then hand the options to `ClaudeSDKClient`:

```python
from claude_agent_sdk import ClaudeAgentOptions, ClaudeSDKClient, HookMatcher

options = ClaudeAgentOptions(
    hooks={
        "PreToolUse": [
            HookMatcher(matcher="Bash", hooks=[check_bash_command]),
        ],
    }
)

async with ClaudeSDKClient(options=options) as client:
    await client.query("Run the bash command: echo 'Hello from hooks example!'")
    async for msg in client.receive_response():
        print(msg)
```